**The self-hosted sandboxes quickstart: what it covers**

The self-hosted sandboxes quickstart for Claude Managed Agents (beta) covers the three things that are new when you run the sandbox on your own infrastructure: a `self_hosted` environment, an environment key that you generate in the Claude Console, and a worker that you run to execute tool calls. The key doesn't apply everywhere. Workers on Claude Platform on AWS and Claude Models on Google Cloud (Anthropic managed) use the platform's credentials in its place.